**The PrivCo Data plugin has an MCP server that runs locally on my machine, plus one skill. Right?**

Yes, that is correct. The PrivCo Data plugin in the Claude marketplace lists two included components. One is the Privco Data MCP server, marked "Runs on your computer". The plugin's 17 MCP tools cover company, people, funding and deal search, profiles, financials and contacts. The other component is a skill called privco-mcp-search, a set of instructions that tells Claude how to use the PrivCo MCP tools correctly for company, people and funding queries, including their non-obvious filter semantics.